A desktop publishing specialist is laying out a research report in Word. An analyst has moved two charts to earlier pages, and the specialist needs to know whether to renumber them, where captions sit and how to style the data credit.

The placement guidelines in the report template of the initiating-coverage skill, from Anthropic's anthropics/financial-services repository, cover each point. Figures should be numbered in order of appearance in the report, so the moved charts take new numbers. Figure 1 is typically the stock price chart or the revenue growth trajectory on Page 1; the word "typically" makes this the usual case and not a fixed rule. Each figure must have its caption directly below the visual. The source line, such as "Source: Company data, [Firm Name] estimates.", should be in a smaller font, italicized, at the very bottom of the figure.